An online plant nursery emails its managers an XML report each evening, but the sections that Claude produces shift in name and order from night to night. Describing the report in a sentence leaves too much open.

A skeleton in the prompt makes the report repeatable. Nested tags fix the sections, sample values show each field's format (`$0.00` for money, `0` for counts, `0.0%` for growth), and `...` after an element marks it as repeating.

```text
Structure the report like this:

<report>
    <summary>
        <metric name="total_revenue">$0.00</metric>
        <metric name="units_sold">0</metric>
    </summary>
    <top_products>
        <product>
            <name>Product Name</name>
            <revenue>$0.00</revenue>
            <units>0</units>
        </product>
        ...
    </top_products>
    <regional_performance>
        <region>
            <name>Region Name</name>
            <growth>0.0%</growth>
        </region>
        ...
    </regional_performance>
    <action_items>
        <item>Action item.</item>
        ...
    </action_items>
</report>
```

With this template in the user prompt, Claude has a named slot and a format for each figure, and it can list several products, regions and action items.